**What happened to the December 2026 MCP release target?**

December 2026 was once the target for the next version of the Model Context Protocol (MCP) specification, but that target no longer applies. The roadmap update of 2026-11-16 gives March 30, 2027 in its place. The release uses the planning finished in August 2026. MCP's six-month release cycle begins with this March 30, 2027 release, which is a targeted date on a roadmap that describes current thinking and may shift.